A command that hangs and a command that prints too much are handled separately in the Python orchestration mode example that Anthropic wrote for the Claude API and `claude-opus-5-6`. The hanging one is cut off after a minute, when `subprocess.run` raises `subprocess.TimeoutExpired` and the handler turns that into an error result. The noisy one has its stdout and stderr joined, stripped and shortened, which protects the model's context window. These bounds limit time and output only, as the commands still run without a sandbox. Two constants hold the values:

```python
BASH_TIMEOUT_SECONDS = 60
TOOL_RESULT_MAX_CHARS = 8000
```